To keep a Claude API key out of Go source code, set it in the environment as `ANTHROPIC_API_KEY` and construct the client with no arguments. The Anthropic Go SDK's default for the key is `os.LookupEnv("ANTHROPIC_API_KEY")`:

```go
client := anthropic.NewClient()
```

When the program should pass the key itself, the tool for that is `option.WithAPIKey` from the SDK's `option` package, written as `anthropic.NewClient(option.WithAPIKey("my-anthropic-api-key"))`.